After a wording change, a Claude-powered crossword-hint app passes 84% of its tests instead of 76%. The test set has 25 clues, each run twice. The developer wants to know whether eight points means anything.

The Claude API skill's build-eval workflow (`/claude-api build-eval`) gives an estimate for pass-rate metrics. The noise floor, the size of swing that chance alone can produce, is roughly:

```
1/sqrt(n·reps)
```

Here `n` is the number of cases and `reps` is the number of repetitions per case. With 25 cases and 2 reps it comes to about ±14 points, so an eight-point rise sits inside the noise.

Both terms shrink the figure. By the same formula, 50 clues at 2 reps and 25 clues at 4 reps each give about ±10 points. The developer can add clues, add repetitions, or do both.